An indie founder likes Anthropic's Long-Horizon Coding Agent Demo, which turns GitHub issues into full-stack apps, but wants it to build her recipe tracker rather than the sample it ships with. By default the demo builds an app called Canopy. To point it at something else, she uses `PROJECT_NAME`, which the agent relies on to find build plans and configure each project. The README recommends an interactive guided setup, started from inside the repository:

```bash
claude
```

According to the README, Claude then checks her prerequisites, helps her create a BUILD_PLAN.md, deploys the infrastructure and triggers the agent, all conversationally. BUILD_PLAN.md is the specification that tells the agent what to build, loaded from `prompts/{PROJECT_NAME}/BUILD_PLAN.md`.